**Q: For some paths I want my Claude Approvals rule to rely on a more thorough Code Review than usual. Can a condition ask for that?**

Use the `(input=value)` form. An input is a value that a rule can set for a classifier run, and writing it in parentheses after the classifier's name makes the condition read a run with that input:

```
"claude/code_review(level=deep) = pass"
```

Here `claude/code_review` is the prebuilt classifier that reports whether Code Review passed. Its `level` input is `quick`, `standard`, or `deep`. The same form sets an input that a custom classifier defines under `inputs` in its `def.yml`, as in `repo/change_risk(rigor=thorough)`. Claude Approvals is in public beta for Team and Enterprise organizations.